For HIPAA, Claude Managed Agents has the status "not eligible". The scope is the whole beta feature: every Managed Agents sub-feature shares the status, including cloud sandboxes, the isolated containers configured as `type: cloud` environments. The exception for self-hosted Managed Agents under Legacy ZDR concerns zero data retention (ZDR) only, and it is not a HIPAA exception.